Drawing an architecture diagram for a trivia-night question generator, a developer adds an arrow from Claude to the team's monitoring service. A colleague asks whose retention rules apply at each end of the arrow.

The arrow is OpenTelemetry export, in which the Claude API sends spans (records of model requests and tool uses) to an observability platform. On Anthropic's side, the feature is eligible for zero data retention (ZDR), with restrictions for Covered Models. Each span has the same ZDR eligibility as the feature that produced it. HIPAA organizations can export metadata.

At the receiving end, the rules are the provider's. Once the spans are delivered, the service that the team chose holds them, outside Anthropic, under that service's retention and access controls.